Object initializers on `AnthropicClient` let C# code set the Anthropic C# SDK's client options by hand. Assigning the API key for Claude API calls looks like this:

```csharp
using Anthropic;

AnthropicClient client = new() { ApiKey = "my-anthropic-api-key" };
```

Setting options manually does not rule out environment variables such as `ANTHROPIC_BASE_URL`. The SDK supports a combination, with some configuration written in code and some drawn from the environment.